Claude in Microsoft Foundry, Claude Platform on AWS and Claude Models on Google Cloud (Anthropic managed) can each be reached from the `ant` CLI, and they share one restriction. Whether requests go to a Foundry resource, the AWS gateway or the Google Cloud gateway, the CLI's worker command is unsupported there. That command is `ant beta:worker`, so a script that depends on it can't be pointed at any of the three.